**Naming rules for a Google Cloud Storage bucket used as External Storage**

Between 3 and 63 characters is the allowed length for the name of a Google Cloud Storage bucket in Anthropic's External Storage Terraform configuration. Only lower-case letters, digits and hyphens may appear, and the first and last characters must each be a letter or digit. A name that begins with `goog` or has `google` anywhere in it is not allowed, and the `gs://` prefix is left off. These rules belong to `bucket_name`, inside `provider_config.gcp` on the Anthropic Terraform provider's `anthropic_beta_external_storage` resource.

```terraform
provider_config = {
  gcp = {
    bucket_name = "acme-safety-retention"
  }
}
```